**"The path to an AI-native SDLC" on reading code**

Anthropic's article "The path to an AI-native SDLC" (December 17, 2026), a guide to getting started with an AI-enabled software development lifecycle, poses the question "Will we ever stop reading code?" Its authors reply, "For some code, probably." They compare the situation to assembly, which few engineers read today, and say some source code can go the same way. They set no universal rule and leave each organization and team to decide according to its needs.